Reporting, human-in-the-loop interaction and project management each have a connected system at ABC Legal: Metabase, Slack and Atlassian respectively. The company's agents can also draw on over 100 tools on its own platform. For recurring runs, ABC Legal uses cron schedules in Bitbucket Pipelines, where repo access, secrets and billing are already taken care of. The connections themselves are made with MCP wiring and credential vaults in the company's Claude Managed Agents deployment, as Anthropic described it in August 2026.